# Reference: what Claude extracts from sample documents in the corporate-legal interview

During setup of Anthropic's corporate-legal plugin (claude-for-legal repository), the cold-start-interview skill collects seed documents, which are prior work products that show how the user's team writes. The skill gives Claude a specific extraction list for each type.

**Diligence request list.** Claude captures the category structure and standard carve-outs, along with materiality thresholds if the list states them.

**Prior issues memo.** Five features are taken: the section structure, the severity scheme, the format of findings, the depth, and who the memo is addressed to.

**Seed minutes.** The list for board and committee minutes is the longest:
- overall structure and section order
- header format (company name, meeting type, date, location)
- how attendance is recorded (directors present or absent, management, guests)
- discussion depth, whether long-form narrative, action minutes or hybrid
- the exact resolution phrasing, such as "RESOLVED, THAT" or "BE IT RESOLVED"
- the convention for referencing exhibits
- signature block format
- standard recitals or boilerplate that appear in every set

Claude writes the result as a `**Minutes template:**` block in the `## Board & Secretary` part of the config.

**Written consents.** Working from either the user's repository of executed consents or uploaded seed consents, Claude extracts the house resolution language, the recital structure (the depth and style of WHEREAS / NOW, THEREFORE), the authorisation language that delegates to officers at the end, any counterparts and electronic signature language if present, and the signature block format. These findings go to `**Consents repository:**` and `**Consent format:**`, also under `## Board & Secretary`.

Resolution phrasing and signature block format appear on both the minutes list and the consents list, so Claude captures them from each kind of document.